**Two benchmark results for programmatic tool calling**

Programmatic tool calling, where Claude's code invokes tools inside a code execution container (Claude API, `code_execution_20260120` or later), produced contrasting outcomes in Anthropic's internal evaluations on a production Claude model.

| Benchmark | Quality | Cost effect |
| --- | --- | --- |
| 75-tool project-management agent | Task accuracy unchanged | Roughly 38 percent fewer billed input tokens |
| τ²-bench (airline, retail, telecom) | Scores unchanged | Roughly 8 percent more cost |

Each τ²-bench turn makes one or two sequential tool calls. Sequential single-call workflows do not benefit from the feature.